On `AnthropicOkHttpClient.builder()`, `responseValidation(true)` sets the client-level default for response validation in the Anthropic Java SDK. Response validation means checking upfront that a Claude API response matches the expected types. With the flag set at build time, it becomes the default for all method calls made through that client. A client built without it throws `AnthropicInvalidDataException` only when a mismatched property is directly accessed.

```java
import com.anthropic.client.AnthropicClient;
import com.anthropic.client.okhttp.AnthropicOkHttpClient;

AnthropicClient client = AnthropicOkHttpClient.builder()
    .fromEnv()
    .responseValidation(true)
    .build();
```